Where were an organization's Claude API requests routed, model by model, during the first week of February 2026? A Claude Console admin can answer that with the legacy Usage and Cost API:

```bash
curl "https://api.anthropic.com/v1/organizations/usage_report/messages?\
starting_at=2026-02-01T00:00:00Z&\
ending_at=2026-02-08T00:00:00Z&\
group_by[]=inference_geo&\
group_by[]=model&\
bucket_width=1d" \
  -H "anthropic-version: 2026-10-21" \
  -H "x-api-key: $ANTHROPIC_ADMIN_KEY"
```

Expect `"not_available"` for any model released before February 2026. The grouping that reveals geographic routing and tracks data residency controls is the `inference_geo` dimension.